**`alwaysLoad: false` for MCP servers in Claude Code**

`alwaysLoad: false` is an MCP server setting whose behavior changed in Claude Code 2.1.287. As of that release, it defers all of the server's tools behind tool search. The following release, 2.1.288, added a related improvement for cloud sessions: a new conversation's first turn no longer waits for a stdio MCP server whose config sets this value.

```
alwaysLoad: false
```